The Performance line of the portfolio-rebalance-review drift-analysis template, part of Anthropic's Claude for Financial Advisors plugin, reports quarter-to-date (QTD), year-to-date (YTD), 1-year and 3-year returns net of fees against the assigned benchmark. The figures are given as the supplying system or document states them, and a report the advisor uploaded or pasted counts as such a document. Two placeholders cover gaps. "— pending assigned benchmark" replaces a benchmark return that is not tied to this household. "— pending [system]" is written when nothing connected or supplied gives performance.